For seven days after the second key of the beta Access Transparency log begins signing on February 5, 2027, a missing second signature is still tolerated: your own verifier should accept such a checkpoint at any time before February 12, 2027. Once that date arrives, the allowance ends and the verifier should insist on the signature. This guidance is for self-maintained verifiers that support the second key's algorithm, ML-DSA-65 (`ml_dsa_65`).